**Q: Which kinds of projects justify starting on Claude Opus 5.6 instead of a cheaper model?**

Projects where intelligence matters most. Starting on Claude Opus 5.6 and optimizing for efficiency later is known as the capability-first approach, and it is best for these cases:

- Complex reasoning tasks
- Scientific or mathematical applications
- Tasks that require nuanced understanding
- Applications where accuracy outweighs cost considerations
- Advanced coding and high-autonomy agentic work

If your project matches one of these, implement with Claude Opus 5.6 first and evaluate it against your requirements. High-volume, straightforward tasks point the other way, toward the efficiency-first approach that begins with Claude Haiku 5.5.